Bash tool calls, hooks and the start commands of stdio MCP (Model Context Protocol) servers have something in common in Claude Code: each is a shell command that Claude runs for the user. A team that wants commands of this kind to pass through its own wrapper script sets `CLAUDE_CODE_SHELL_PREFIX`. That variable should not be confused with `CLAUDE_CODE_PROCESS_WRAPPER`, which covers the processes Claude Code launches from its own binary.